**Q: Warp's self-improving agents: does a person still sign off on the changes?**

Yes. When Warp's improver agent, the scheduled observer that turns human feedback into edits, opens a PR updating a skill file, a human reviews it, approves it and merges it. After the merge, the next run of the skill inherits the new knowledge. In the issue triage case, the triage skill picks up the revised instructions the next time it handles a GitHub issue. That last human step closes the self-improvement loop, and it keeps a person in control of what actually changes in the agent's instructions.